**Q: I wanted to use the last-updated timestamp on an Anthropic telemetry destination as a change detector. Which events move it and which don't?**

In the Anthropic Terraform provider's `anthropic_beta_telemetry_destination` data source, `updated_at` is the time of the last change to the destination's configuration or state. The documented cases are these:

- An update that sets a header value always changes it, even when the value is the same as before.
- An update that changes the destination's workspace list changes it.
- Adding or removing a single workspace on that list doesn't change it.
- Changes to `delivery_health`, the most recent delivery results, don't change it.

As a detector it therefore has two gaps. It moves when an identical header value is set again, and it stays still when a single workspace is added or removed.